**Question:** People on my team say "SPIFFE" and "SPIRE" as if they were one thing. Which of them does Anthropic support for Claude API federation?

**Answer:** They are related but different. SPIFFE is the CNCF standard for issuing identity to workloads. SPIRE is the open-source reference implementation of that standard, and several commercial products also issue SPIFFE-conformant identities.

Anthropic's Workload Identity Federation (WIF) for the Claude API isn't tied to SPIRE. It federates with any SPIFFE implementation, open source or commercial, that emits OIDC-compatible JWT-SVIDs (signed JSON Web Tokens that carry a workload's SPIFFE identity). What you need to check is whether your issuer produces that kind of token. The SPIFFE project site keeps a list of commercial software that implements SPIFFE.